**When should my app warm the prompt cache so the first user doesn't wait?**

*We have a big system prompt, and the first person to use our app hits a cold cache. When do I prime it?*

On the Claude Messages API, make a pre-warm request when your application starts, or on a scheduled interval. A pre-warm request sets `max_tokens: 0`: the API reads the prompt, writes the prompt cache at your `cache_control` breakpoint, and returns without generating output. Order matters. Let the pre-warm request complete, and only then send real user requests. By that point the system-prompt prefix that both requests share is already cached, so the first real request can read it, which can lower time-to-first-token for that user.